**What are those `[ref_1]`, `[ref_4]` tags in browser use output for?**

They're element references. When your application answers a `read_page` call from Claude's browser use tool (`browser_toolset_20260801`), the result is a text block in which every element carries one:

```text
link "Documentation" [ref_1]
link "Getting started" [ref_2]
textbox "Search docs" [ref_3]
button "Search" [ref_4]
link "Pricing" [ref_5]
```

A reference gives Claude a handle it can act on. After receiving this list, a supported model such as `claude-opus-5-6` can click `ref_4` on its next turn to press the Search button, without first having to locate that button in a screenshot.